**I maintain one cost model for several clouds. Do I need per-provider branches for Claude refusal billing?**

One set of rules is enough, because refusal and fallback billing works the same way on every platform. It is listed as stable on the Claude API, Amazon Bedrock, Amazon Bedrock (bedrock-runtime), Claude Platform on AWS, Claude Models on Google Cloud (both Anthropic managed and Google managed) and Microsoft Foundry. On all of them, refusals and fallback carry no charge of their own. A refusal partway through a response is billed in any category, a refusal before any output is billed or not according to `stop_details.category`, and a retry on another model is a separate charge at that model's prices. The billed categories can change.